"transcribe this video" is a request that one Claude skill lists after the words "Trigger on:" in its description, as one of the phrases meant to activate it. The skill's job is to pull auto-generated captions from the browser to transcribe YouTube videos and playlists. It is `youtube-transcriber`, which comes with the YouTube Transcriber plugin in the Claude marketplace.